Ingrid's project lives on a desktop in her studio, but she spends afternoons away from that desk. She wants to keep directing Claude Code from claude.ai or from the Claude app while she is out.

Remote Control is the Claude Code feature that fits. Running `claude remote-control`, or its alias `claude rc`, starts a Remote Control server through which she controls Claude Code from claude.ai or the Claude app:

```bash
claude remote-control --name "My Project"
```

Ingrid shouldn't expect a chat prompt in that terminal. The command runs in server mode, which means there is no local interactive session. Shutting the server down later doesn't have to end her work either: after it has been stopped, the sessions it was serving can be brought back.